**Amazon Bedrock prefixes for Claude Haiku 5.5**

Amazon Bedrock is the one place where Claude Haiku 5.5's model ID carries a prefix, and it comes in two forms:

```
anthropic.claude-haiku-5-5          Amazon Bedrock
global.anthropic.claude-haiku-5-5   Amazon Bedrock (bedrock-runtime)
```

Every other listed platform names the model `claude-haiku-5-5`, without a prefix: the Claude API, Microsoft Foundry, Claude Platform on AWS, and Claude Models on Google Cloud in both its Google managed and Anthropic managed forms.